**Which GCP project takes the STS billing and quota when Claude Desktop uses Workforce Identity? Do I have to specify one?**

You don't have to. With Workforce Identity in Claude Desktop on 3P, users sign in at your own identity provider and the app exchanges their token at GCP STS. Billing and quota for STS go to the project named in `inferenceVertexWorkforceUserProject` ("Workforce Identity billing project", a string, since 1.10628.0). Left unset, it defaults to your Vertex project ID, the value of `inferenceVertexProjectId`.

Should a bootstrap server deliver this key, it applies only after the user approves it, unless machine-scoped device management set that server's address; `trustBootstrapDelivery` overrides that default. Values from an MDM profile, the local configuration file or the Enterprise Admin Console skip approval.